Jentic is a listing in the Claude marketplace, found at claude.com/marketplace/plugins/jentic. It lets a user search more than 10,000 APIs from inside Claude. The listing carries the tagline "Search 10,000+ APIs and get the one you need" and offers an "Add to Claude" button. Its stated job is API discovery: helping someone locate a suitable API without leaving the Claude conversation.